Creating orders, releasing purchase orders, confirming shipments and adjusting inventory are the four fixes available after a purchasing or production problem has been traced in Infor M3. These are the corrective actions listed for Claude on the Claude marketplace page of the Infor plugin, which links Claude to Infor CloudSuites.